**A Claude Code session with no valid credential**

A Claude Code session that has no valid credential can be fixed by signing in through `/login`, using either a Claude subscription or a Console account. Anyone relying on the `ANTHROPIC_API_KEY` environment variable should check that it is both set and exported in the same shell that started `claude`. Claude Code reports the missing credential as `Not logged in · Please run /login`.